**Three ways to run `ant apply`: which does what?**

*I keep seeing it with `--dry-run`, with filenames, and with nothing at all. Quick rundown, please.*

All three work on Managed Agents resource files through Anthropic's `ant` CLI:

```sh
ant apply --dry-run -v agents/summarizer.md environments/cloud.yaml
ant apply agents/summarizer.md environments/cloud.yaml
ant apply
```

The first prints the plan with every field and changes nothing. The second prints the plan and then asks (y)es / (n)o / (d)etails, a prompt that needs a terminal. Without one, `ant apply` prints the plan and exits, applying only with `--yes`. The third, with no arguments, reconciles every file already tracked in `claude-lock.json`, the lock file that stores each resource's ID.